Magnific, an AI creative platform that is multi-model by design, tested frontier and open models side by side when choosing the model for the center of its agent. Its method is a blind human evaluation. Evaluators score a fixed set of creative tasks, comparing Magnific's agent running on different models with other creative agents on the market. Claude was the model chosen through this process.